Although the zero data retention (ZDR) step is listed third in Claude API user profile setup, you can start it before you finish the other two. Those two are creating user profiles and sending their IDs, and checking that end customers' requests carry a user profile ID. The ZDR step applies if you offer ZDR in promptable offerings on certain models to end customers, the customers who use Claude through your product or platform.